The CLI, the client SDKs, the Terraform provider, and the libraries and integrations make up Anthropic's four kinds of official Claude API tooling. The CLI is `ant`, used for shell scripting and interactive work. The client SDKs are general-purpose Messages API clients in eight programming languages. The Terraform provider, `anthropics/anthropic`, manages Claude Platform resources as code. Libraries and integrations differ from the SDKs in that they present Claude inside another framework's API surface instead of exposing the Messages API directly.